Lena has just finished `mcp_server.py`, a Python MCP (Model Context Protocol) server for a recipe publisher. The client app doesn't exist yet, and she was about to write a throwaway script merely to check that the server returns the right data.

The MCP Inspector spares her that work. It lets her test resources, the MCP feature that exposes data to clients, from a browser. She starts her server with:

```bash
uv run mcp dev mcp_server.py
```

With the server running, she opens her browser and connects to the inspector. There she finds her resources listed and can click one, such as `docs://documents`, to test it and look at the response.